**An overnight job that should outlast an outage**

Each night, Gabriel's migration script runs with nobody watching. It is built on the TypeScript Agent SDK, and twice it died during a temporary capacity problem. He wrapped it in a shell loop that restarts everything, and he found that raising the retry count stopped helping at 15.

For unattended runs that must wait through longer outages, Claude Code offers `CLAUDE_CODE_RETRY_WATCHDOG=1`, which makes it keep retrying transient capacity errors. Gabriel passes it to the CLI subprocess through the `env` option of `query()`:

```typescript
options: {
  env: { ...process.env, CLAUDE_CODE_RETRY_WATCHDOG: "1" },
}
```

On Claude Code v2.1.199 or later, setting this variable has two more effects. The cap of `15` on `CLAUDE_CODE_MAX_RETRIES`, the maximum number of API retries, no longer applies. The default retry count for other transient errors becomes `300`, in place of the usual `10`.